**Can I paste the first error onto every skipped computer action?**

When one action in a turn fails, I copy its message into the results for the later calls. Claude API, `computer_toolset_20260801`.

**Answer:** Keep that message for the action that really failed. The later calls never ran, and the computer use tool has a halt text for them: "Not executed: an earlier computer action in this turn failed." It goes in `content`, with `is_error` set to true:

```json
{
  "type": "tool_result",
  "tool_use_id": "toolu_01Sb4g7TkY9wLu3pX6zM8eQc",
  "toolset_name": "computer",
  "content": "Not executed: an earlier computer action in this turn failed.",
  "is_error": true
}
```

Send one such block for each skipped call, each carrying that call's own ID. Calls that completed before the failure keep their normal results.